**Q: npm failed inside a Claude Code sandboxed command, and there's no log in `~/.npm/_logs`. Where did it go?**

Look in the sandbox's temp folder. Claude Code 2.1.359, dated January 5, 2027, changed sandboxed commands on macOS and Linux so that npm writes its logs there rather than to the usual location in your home directory. In the same change, `~/.npm/_logs` stopped being writable by default for sandboxed commands. Any script or habit that expects a sandboxed npm run on macOS or Linux to leave its log under `~/.npm/_logs` needs to check the sandbox's temp folder instead.